**Claude 3.5 Sonnet versus Claude 3 Haiku in a recorded Text to SQL run**

Claude 3.5 Sonnet and Claude 3 Haiku were compared in a recorded run of Promptfoo, an open source LLM evaluation toolkit, in the Claude Cookbook guide "Text to SQL with Claude" (September 23, 2024). Claude 3.5 Sonnet passed the test assertions more consistently, but its latency, cost and token usage were higher than those of Claude 3 Haiku. The pass rates, latencies, token counts and costs in the guide's chart are hardcoded from that run on older models. Getting figures for current models requires running `promptfoo eval` again.